**A one-time Anthropic SDK warning appears after our upgrade, and our auth token isn't being used. We set both the key and token env vars. Related?**

Yes. If `ANTHROPIC_API_KEY` and `ANTHROPIC_AUTH_TOKEN` are both set and your code passes no credential, the C# v13, Go v2 and Java v3 SDKs pick the API key, because it's first in their lookup order. Under API version `2026-10-21` a client holds one credential, so the token isn't sent.

Each SDK warns once: C# writes to stderr, Go logs the warning, and Java writes to `System.err`. If the token is what you want, unset `ANTHROPIC_API_KEY` or pass the token in code, which makes the SDK ignore both variables.